Several actions stay outside automatic approval in Claude Code whichever permission mode is active, including `bypassPermissions`. Subscribing to MCP events is one, and the cross-session messaging safeguards are another. The first file transfer from your computer to each supporting connector also counts, except for Google Drive, Gmail, and Microsoft 365. Finally, tools that need you to interact are never auto-approved by a mode: the built-in `AskUserQuestion` tool and any MCP tool marked `requiresUserInteraction`.